Marisol runs the IT desk for a mid-sized architecture firm. Each morning the internal help channel holds a dozen new posts, and most of them need one of two things before any real work starts: a pointer to an existing policy, or a question back such as "which laptop model do you have?" She spends her first hour typing those replies.

Claude Tag fits this job. Added to an IT help channel that has the IT knowledge base connected, Claude Tag can give every request its first response from that knowledge base. If the team's policies already answer the question, Claude replies with the answer. If the requester left out a detail, Claude asks for it. Because that first step is what most requests in an internal help channel need, Marisol can turn her attention to the requests that need her decision.